**Working with several tabs in the browser toolset**

Managing tabs through the Claude platform's beta Messages API browser toolset revolves around the tab_id, the identifier of a tab. Opening an empty tab yields a tab_id, which is what `new_tab` returns. An overview of everything open, with tab_id, title and URL for each tab, comes from `list_tabs`. Given a tab_id, the tab can be made active with `switch_tab` or shut with `close_tab`.